**Learning whether Claude Code hooks blocked, failed, or ran slowly**

After a set of hooks runs in Claude Code, telemetry sorts the outcomes into four counts. Blocking decisions go in `num_blocking`, failures that did not block go in `num_non_blocking_error`, cancellations before completion go in `num_cancelled`, and successful completions go in `num_success`. The wall-clock time for all the matching hooks is `total_duration_ms`. These figures describe the same hooks that a hook execution start event counted, and OpenTelemetry delivers them in `claude_code.hook_execution_complete`.